Several early teams moved from a vulnerability scan to an applied patch in one sitting, where security and engineering groups would otherwise have spent days going back and forth. Anthropic cited this when naming time from scan to fix as the metric that matters. Its other two lessons were the paramount importance of detection quality and teams' preference for ongoing coverage over one-off audits. All three came from two months in which hundreds of enterprises ran Claude Security in production.